**Models in Claude's voice mode**

Voice mode, the spoken-conversation feature of the Claude apps, can use the same Claude models as text chat, so it can keep up with harder questions and not just quick ones. The models available follow the user's plan. When it is turned on, voice mode starts with the model last used in text chat (for example, Sonnet, Opus, or Haiku) and automatically switches to the latest generation of that model. Claude Fable is not currently available in voice mode.